**Q: Renamed a vault credential and tagged it via the Claude API. Will the response show my changes? And what do the date fields look like?**

In the example for the beta Update a Credential endpoint (`POST /v1/vaults/{vault_id}/credentials/{credential_id}`, header `anthropic-beta: managed-agents-2026-04-01`), the response shows the values that the request sent. The request body is:

```json
{
  "display_name": "Example credential",
  "metadata": {
    "environment": "production"
  }
}
```

The HTTP 200 response then carries `"display_name": "Example credential"` and `"metadata": {"environment": "production"}`. Keep in mind that `metadata` in the request is a patch: a string value upserts a key, null deletes it, and omitted keys are preserved.

As for dates, `created_at` and `updated_at` are timestamp strings such as `"2026-03-15T10:00:00Z"`. The third time-related field, `archived_at`, is `null` in that example.